Tired of confirmation prompts, a contractor building a wedding-seating planner proposes a one-line shortcut: answer yes to every tool call the agent pauses on. Some runs happen while the planner's owner is at the screen, others while nobody is.

Claude Managed Agents (beta) can pause a tool call for approval under the `auto` permission policy. In the Rust event-streaming loop, a function the developer writes, `approve`, makes that decision, either by asking a person or by applying the developer's own rule. It should never allow every paused call, and when nobody is watching the run it should deny.

```rust
fn approve(name: &str, input: &serde_json::Value) -> bool {
    if !someone_is_watching() {
        return false;
    }
    ask_owner(name, input)
}
```

`someone_is_watching` and `ask_owner` are the planner's own helpers. The loop turns the answer into an allow or deny decision and sends it to the session as a `user_tool_confirmation` event.